On his first week, a junior backend developer opens a sample project expecting a file that describes the machine where an agent's tasks will run. He finds a YAML file and asks his mentor what it stands for, since the actual compute is supposed to come from Daytona.

The file is `environments/webhook-demo.yaml`, in the `managed-agents/self-hosted-sandboxes/webhook-demo/` directory of the `anthropics/claude-quickstarts` repository. It declares the self-hosted environment for the demo. In these self-hosted sandbox demos, an environment is a work queue rather than a sandbox template, and in the webhook-demo the provider you deploy drains that queue. So his Daytona deployment is the part that takes work from the environment. The same YAML file serves the other webhook-started providers too: `cloudflare-containers/`, `cloudflare-worker/`, `modal/` and `vercel/`.